One hour is the longer of two time limits that apply after an Owner revokes a connect token on an MCP tunnel in Claude Enterprise. The shorter, usual limit is about 5 minutes. Both measure how long the token's already open connections can last, and during that time the token's holder can still take your requests, although the token alone doesn't let them read the requests. The 1-hour limit applies during an outage of Anthropic's token check.